An IT director at a research institute has been asked by several labs to bring in Anthropic's tools, and she needs to know which Claude offering suits which job and how a rollout across the organization would proceed. Anthropic's Claude Science product guide, listed as a 38-minute read, is written for this kind of planning. It begins by explaining which Claude surface to reach for when. It then goes deep on deploying Claude Science, Anthropic's beta application for every digital step of life science, inside a research organization. That part includes customer examples, a rollout roadmap, and answers to the questions that CIOs and IT leaders ask. She can use the opening comparison to sort the labs' requests, then turn to the roadmap and the questions for IT leaders when planning the deployment. The guide is at https://claude.com/resources/guides/claude-science-product-guide.